**Unified Claude: admin controls in Claude Enterprise**

Unified Claude can be turned off by admins of a Claude Enterprise organization. Anthropic's Claude changelog names two scopes for this control: the whole organization, or a role. Unified Claude brings chat and Claude Cowork together on web, desktop, and mobile, and it is on by default for eligible existing Enterprise organizations whose admins had not turned it on or off.